"Which operations does my handler have to cover?" asks a developer whose tabletop role-playing assistant keeps campaign notes between game nights. Her first draft only reads and writes whole files, and she wants Claude to fix a misspelled town name, add a line to a quest log and retire finished storylines.

The Claude API memory tool has six commands: `view`, `create`, `str_replace`, `insert`, `delete` and `rename`. Together they let Claude create, read, update and delete files in the `/memories` directory, which persist between sessions. Because the tool is client-side, her implementation controls storage, so the backend should handle all six. The Python, TypeScript, Java and C# SDKs provide helper classes or functions for that backend.

The reference implementations have no built-in access control, so a service with several game groups needs per-user directories and authentication. Secrets never belong in these files.